**Which Ctrl+X sequences are already taken at Claude Code's main prompt? I want to avoid collisions.**

The main input area is the `Chat` context, and Claude Code binds eleven default chords (keystroke sequences written with spaces) on the `ctrl+x` prefix there:

```text
ctrl+x ctrl+k
ctrl+x ctrl+e
ctrl+x enter
ctrl+x ctrl+a
ctrl+x ctrl+s
ctrl+x tab
ctrl+x ctrl+=
ctrl+x ctrl+-
ctrl+x ctrl+_
ctrl+x =
ctrl+x -
```

Four of them depend on your version. `ctrl+x enter` needs v2.1.247 or later, `ctrl+x ctrl+a` and `ctrl+x tab` need v2.1.260 or later, and `ctrl+x ctrl+s` needs v2.1.275 or later. To remove one, set it to `null` in a `Chat` block of `~/.claude/keybindings.json`. Other contexts, including `Task` and `Pane`, define their own `ctrl+x` chords.